**Declaring `claude/channel/permission` in TypeScript**

`claude/channel/permission` is the capability entry that tells Claude Code to forward permission prompts to a channel server, an MCP server that pushes events into the session. It goes next to `claude/channel` under `experimental` in the `Server` constructor from `@modelcontextprotocol/sdk`:

```ts
capabilities: {
  experimental: {
    'claude/channel': {},
    'claude/channel/permission': {},
  },
  tools: {},
},
```

Add it only to channels that authenticate senders. Channels are in research preview; Team and Enterprise organizations must explicitly enable them.